A community radio station's show-notes tool is deployed from a `python:3.9` Docker image and tested on 3.9 in CI. The volunteer who looks after it worries that a new major release of the Claude client will take the tool down overnight.

It will not. The `anthropic` Python SDK 1.x requires Python 3.10 or newer, and on 3.9 `pip` simply keeps resolving the last 0.x release, so nothing breaks while the project stays put.

Adopting 1.x means deliberately raising every 3.9 floor. The places to check are `requires-python = ">=3.9"`, trove classifiers, a `3.9` entry in the CI matrix, tox or nox environments, and the base image.

```toml
requires-python = ">=3.10"
```

Dropping 3.9 is a decision for the project's owner, so the floor bump and CI-matrix edit are best proposed as their own change.